**Chargeback for Claude Code**

*Each product group pays its own tooling bill here. Can I work out each group's share of Claude Code spending programmatically?*

Yes. Cost tracking and allocation is a common use of the Claude Code Analytics API: organizations monitor spending patterns and allocate costs by team or project. Every record names an `actor` and lists per-model estimated costs in `model_breakdown`. Supply your own mapping from actor to group, then sum in Python:

```python
cents = {}
for record in response["data"]:
    actor = record["actor"]
    who = actor.get("email_address") or actor.get("api_key_name")
    team = team_of[who]  # your own mapping
    for m in record["model_breakdown"]:
        cents[team] = cents.get(team, 0) + m["estimated_cost"]["amount"]
```

`estimated_cost.amount` is an estimate in US cents, so 113 means $1.13. Only Claude Code usage on the Claude API is included.